Logged `usage` objects from Claude API calls can produce a baseline cost at no charge. The application's records are rolled up per task, not per request, and four token counts are priced, each at its own rate: regular input, cache writes, cache reads, and output. The `/claude-api cost-optimize` workflow treats this roll-up as a way to get the baseline from history, with rates taken from the pricing page.